Kwame, a QA engineer, had unpacked the video toolkit, copied its libraries and made the links. Before running his first test, he asked how to tell his shell session where those libraries lived.

The last of the four Qt5 setup steps for the Zoom Video SDK on Linux answers this. The Qt5 dependencies guide in the partner-built Zoom plugin, in Anthropic's knowledge-work-plugins repository, sets the library path by appending the SDK library directory to the `LD_LIBRARY_PATH` environment variable:

```bash
export LD_LIBRARY_PATH=$LD_LIBRARY_PATH:/path/to/lib/zoom_video_sdk
```

Kwame replaces `/path/to` with the real location on his machine. Because the new value begins with `$LD_LIBRARY_PATH`, existing entries are kept and `lib/zoom_video_sdk` is added at the end. That directory holds the bundled Qt5 libraries that the Zoom SDK requires. The guide uses the same command as one fix for "libQt5Core.so.5: cannot open shared object file".